**Worked example: 40 timesheets, two ways**

Meridian, a fictional consultancy with 40 engineers, asked its Messages API agent which engineers were under 70% utilization in June 2026. The agent had `list_employees` for the roster and `get_employee_hours` for one engineer's timesheet. The runs come from a Claude Academy demo recorded in September 2026 on `claude-sonnet-5`, and newer models may produce different numbers.

**Step 1: measure.** After each `client.messages.create(...)` call, the Python loop ran `print(resp.usage.input_tokens, "input tokens")`. Request 1, holding the tool definitions, system prompt and question, came to 606 tokens. By request 37 the count was 47,905, with 36 earlier tool results added. Comparing an early count with a late one showed that tool results were the part that grew.

**Step 2: check the shape of the work.** One timesheet lookup doesn't depend on another, which is the case programmatic tool calling fits. In that feature Claude writes a script that calls the tools and reads only what the script prints. It would have helped little if Claude had needed to reason over each timesheet before making the next call.

**Step 3: compare runs.**

| Run | Requests | Tool calls | Input tokens | Token cost |
|---|---|---|---|---|
| Classic loop | 42 | 41 | 1,124,799 | $2.29 |
| Programmatic tool calling | 3 | 41 | 28,486 | $0.0667 |

Costs use September 2026 prices, and code execution time is billed separately from tokens.

Meridian's own code still ran every tool. Whenever the script called one, the response's `stop_reason` was `"tool_use"` and the result went to the script instead of to Claude. The script can run tools in parallel, so one response can carry many calls, which is how 41 calls fit into 3 requests.